Supported models for the Claude Messages API tool loop with thinking (Claude thinks, calls a tool, then receives the result) are listed as follows.

- Opus: `claude-opus-5-6`, `claude-opus-5-5`, `claude-opus-5`, `claude-opus-4-8`, `claude-opus-4-7`, `claude-opus-4-6`, `claude-opus-4-5-20251101`
- Sonnet: `claude-sonnet-5-6`, `claude-sonnet-5-5`, `claude-sonnet-5`, `claude-sonnet-4-6`
- Haiku: `claude-haiku-5-5`, `claude-haiku-4-5-20251001`
- Fable: `claude-fable-5-2`, `claude-fable-5-1`, `claude-fable-5`
- Mythos: `claude-mythos-5-2`, `claude-mythos-5-1`, `claude-mythos-5`, `claude-mythos-preview`